`claude_code_routines_enabled`, `claude_code_workflows_enabled` and `claude_code_fast_mode_enabled` are update types in the Claude Compliance API. In that order, they record changes to an organization's Claude Code routines setting, Claude Code Workflows setting and Claude Code fast mode setting. They are entries in the `updates` array of a `ClaudeOrganizationSettingsUpdated` activity, which `GET /v1/compliance/activities` returns. All three carry an optional `current_value` and `previous_value` typed as boolean or null.

```json
{
  "type": "claude_code_fast_mode_enabled",
  "current_value": true,
  "previous_value": false
}
```